Hotel group IT administrator Basim manages front desk computers, some Macs and some Windows PCs, where many different people sign in to Claude Desktop. He wants rules about locally installed tools that stay with each machine regardless of who is using it.

Device keys do this. A device key is a setting that a device management tool installs on a computer, and it applies there whichever account signs in. On macOS it goes in a configuration profile, and on Windows it goes under `HKEY_LOCAL_MACHINE` in the registry.

Several keys govern desktop extensions, the local MCP servers that members install in Claude Desktop. A key that turns off extensions or the extension directory takes priority over organization settings. If Basim sets `isDesktopExtensionEnabled` to `false` on a front desk computer, extensions stop loading there even when the organization's settings allow them.